**I'm brand new to this. The List Memories route on Amazon Bedrock has a `{memory_store_id}` placeholder in it. Do I put a memory's ID there, the thing that starts with `mem_`?**

No, that slot takes the ID of the store, not of an individual memory. In the Claude API beta on Amazon Bedrock, `memory_store_id` is the only path parameter of List Memories. It is a string that identifies the memory store you want to list from, and it has the form `memstore_...`. With a sample ID filled in, the request line looks like this:

```
GET /anthropic/v1/memory_stores/memstore_01Wf3kQ8tZxB2mVr7HcJ4aNd/memories
```

IDs that begin with `mem_` belong to the individual memories that come back in the response.